**Model switch compatibility depends on the from-model and the to-model**

A model switch keeps or drops reasoning according to a pair: the Claude model that wrote a thinking block and the Claude model now receiving it. The platform doesn't change the outcome for that pair, so Claude Opus 5.5 can't read Claude Fable 5.1's blocks on the Claude API, Amazon Bedrock, or anywhere else. After several switches, look up every model that appears in the history separately, each against the model you are moving to.